**DNS egress in the claude-cookbooks Kubernetes tier**

The Kubernetes hosting tier for the Claude Agent SDK in Anthropic's claude-cookbooks repository restricts the outbound traffic of agent pods with a NetworkPolicy, but it has no DNS-level egress control. Port 53 stays open to any resolver so that node-local DNS caches keep working. The cost of that choice is that DNS tunneling remains a residual exfiltration channel. If the cluster talks to kube-dns/CoreDNS directly, a note in `manifests/network-policy.yaml` shows how to tighten the rule.